# Troubleshooting Claude Code behind a gateway after 2.1.257

These entries cover behavior introduced by Claude Code 2.1.257 (September 1, 2026).

**"I chose `fable`, but the session runs Fable 5."**
The release made Claude Fable 5.1 (`claude-fable-5-1`) the default Fable model, with a 1M context window and a price of $10/$50 per Mtok (million tokens), plus $0.25/Mtok for this model's cache reads. Claude apps gateway sessions were an exception: `fable` and `best` kept resolving to Fable 5 for the time being, because a gateway not yet configured for Fable 5.1 rejects it. Open `/model` and select Fable 5.1 to use it.

**"Model discovery contacts the gateway although nonessential traffic is disabled."**
This is intended. With the variable below, discovery began running even when `CLAUDE_CODE_DISABLE_NONESSENTIAL_TRAFFIC` is set, since the only thing it queries is your gateway.

```
CLAUDE_CODE_ENABLE_GATEWAY_MODEL_DISCOVERY=1
```

**"A discovered `/model` entry only says 'From gateway'."**
The picker gained support for a `description` supplied by the gateway. An entry that arrives without one keeps the "From gateway" label.

**"Which requests check the pinned certificate?"**
The managed settings fetch already verified the Claude apps gateway's pinned TLS certificate. Sign-in and token refresh requests started verifying it too.

**"Credentials are missing from my MCP debug output."**
MCP connection and OAuth debug/error logs began redacting credentials carried in a server's URL or request headers.

**"Our policy helper started mid-session."**
Cached server-managed settings can shadow a `policyHelper` from MDM or `managed-settings.json` at launch. After this release, the helper runs (or Claude Code exits) as soon as the fetch reports those settings removed, without waiting for the next launch. Look in `/status` for helper refresh failures.